An MCP server that checks the issuer in tokens needs to accept two values when OAuth metadata is edited for an MCP tunnel in Claude Enterprise: the former identifier and the new one on the route's tunnel hostname. This applies if the authorization server includes `issuer` in its tokens. The MCP server may not be the only system affected, so review every other application that validates the same field. The change comes from the split metadata method, which replaces the authorization server's `issuer` with the tunnel hostname.